**What the Claude bash tool costs in tokens**

The bash tool (`bash_20250124`) lets Claude ask for shell commands, which the calling application runs and reports back in a `tool_result` block. Using it adds input tokens in three ways.

The first is the tool definition itself, whose size depends on the model generation:

| Model | Input tokens added by the bash definition |
| --- | --- |
| Claude 4.7 and later models, Claude Mythos Preview | 325 |
| Claude 4.6 and earlier models | 244 |

The second is the tool use system prompt. That prompt is sized per model and applies whenever a request carries any tool at all. The 325 or 244 tokens do not replace it or include it; they are added on top.

The third is whatever comes back from the shell. Command output on stdout and stderr, error messages and the contents of large files all consume further tokens. This part is not fixed: it depends on what the commands print.

Large output is also a correctness matter. The Claude API never shortens a tool result on the application's behalf, and a request that is too large is rejected. An application that runs `cat` on a very long file therefore has to cut the text down itself before placing it in the `tool_result`. Doing so avoids the rejection and also lowers the number of tokens that the result consumes.